Oluwaseun's Rust service reads a value from Claude API responses that his installed library has no type for. He used to fetch it with `field()`, and after an upgrade the method is missing.

Version 0.3.0 of the Anthropic SDK for Rust, released on 2026-12-18, removed `field()` and `extra_fields()` from the types. There are two ways to read a field that the SDK doesn't know. The first converts the value to JSON and indexes it by the field's name:

```rust
serde_json::to_value(&value)?["name"]
```

The second is to call `unvalidated()` on the call. His program then needs the `serde_json` crate, so he adds it to his dependencies.

Oluwaseun also passes some of these values back in later requests and wonders whether the extra data gets dropped. It does not: unknown fields are still kept, and they are sent back with the value.